A travel-booking company keeps separate workspaces for its chat agent, its itinerary writer and its internal tools. Anthropic has flagged messages in two of them, and a developer starts planning one credential per workspace to read the text.

One is enough. On Claude Platform, the Safety Cases API (beta, part of the Compliance API) lets a team read the flagged messages listed in a Safety Case, the item that Anthropic sends for investigation. To read them, the developer gets an access token with the `flagged_messages:read` scope. Getting it requires the admin role in the Claude Console organization.

The token covers every workspace in its organization, even when it was obtained for a single workspace. It can come from a CLI sign-in on a personal computer or from Workload Identity Federation for a workload. The CLI route is:

```bash
ant auth login --profile flagged-messages --scope flagged_messages:read
```